Priya builds a Model Context Protocol (MCP) server for an architecture firm, and one of its tools needs a floor plan from the user. She wants the chat application to open an ordinary file chooser and hand the selected file to her tool, and she wonders who is standardizing that.

The group to follow is the MCP File Uploads Working Group. It exists to define how MCP tools and elicitation requests (requests in which a server asks the user for input) declare file inputs. With such a declaration, a host, meaning the application the user works in, can present a native file picker and pass the content of the chosen file to the server. The work is anchored on SEP-2356, which the group's charter lists as Draft, so Priya should treat the mechanism as proposed.